Engineers at a robotics company work on remote build machines over SSH, and the platform team has a preferred SSH program on every laptop. They ask the administrator whether Claude Desktop can be told which program and which connection engine to use.

Two managed configuration keys cover this, and both shipped as beta. `sshClientPath`, added in Claude Desktop v1.46388.1 (2026-09-04), is a string naming the SSH client program. `sshTransport`, added in v1.52386.0 (2026-09-10), is an enum that selects the SSH connection engine, with the values `auto`, `system-openssh` or `builtin`.

These names are the MDM keys for plist or registry deployment. For a local file or bootstrap remote configuration, both go under `codeSurface` in JSON:

```json
{
  "codeSurface": {
    "sshClientPath": "<string>",
    "sshTransport": "system-openssh"
  }
}
```

Because the keys arrived in different releases, a device needs v1.52386.0 or later to have both.